**Re-allowing Inference hooks doesn't restore enforcement**

Consider a Claude Enterprise Owner who had Inference hooks blocking denied prompts, and who later turns on **Allow for your organization** again. Traffic goes uninspected at that point, whatever the earlier setup was, because allowing the feature resets enforcement to off every time. Inspection by the AI security server resumes only when the Owner turns **Enforce verdicts** back on. In a brand-new configuration, an endpoint must be saved first; until then, that switch is off and shows the **Requires endpoint** badge.